Rohan's team reaches Claude Code through Google's Vertex AI. After an update he notices that a tool lookup feature used by friends on other setups is not active for him, and he suspects a mistake in his configuration.

The cause is a deliberate default. Claude Code 2.1.119 disabled tool search by default on Vertex AI. The reason was an error about an unsupported beta header, which the new default avoids. This change in the release was specific to Vertex AI.

The feature was not removed. A Vertex AI user who wants tool search opts in with `ENABLE_TOOL_SEARCH`. Before Rohan does so, he should keep in mind why the default changed: it exists to avoid the unsupported beta header error. Leaving `ENABLE_TOOL_SEARCH` alone keeps the 2.1.119 default, with tool search off.